**Code review: environment setup and teardown for a Claude Code runner test**

The pull request creates a Claude Code self-hosted environment (public beta, Team and Enterprise plans) for a CI run. Its description says `ADMIN_TOKEN` was copied once into a stored CI variable.

```bash
create=$(curl -fsS -X POST \
  -H "Authorization: Bearer $ADMIN_TOKEN" \
  -H "anthropic-beta: ccr-byoc-2025-07-29" -H "anthropic-version: 2023-06-01" \
  -H "content-type: application/json" \
  -d '{"name":"ci-test-environment"}' \
  https://api.anthropic.com/v1/code/runners/self-hosted/pools)
echo "$create"
```

**1. Stored token.** The admin token is a claude.ai OAuth access token for an account holding an Owner role. Mint it with `claude auth login` on that account, and read the current value on every run from where Claude Code stored it. Don't keep a copy: the CLI rotates the access token, and the refresh grant is capped at 30 days.

**2. Token in the arguments.** As written, the header sits in curl's argument list and the process list. Use `-H @-` and supply `<<<"Authorization: Bearer $ADMIN_TOKEN"` on stdin. Confirm curl 7.55 or later, since earlier versions take `@-` as a literal header and send no authorization.

**3. Echoed response.** The URL, body and remaining headers are right, but `echo "$create"` prints `.pool_secret`, a long-lived credential that can register runners into the environment. Extract it with `jq -er .pool_secret` into a masked CI secret, and print only `.pool.pool_id`.

**4. No teardown.** Delete the environment when the run finishes so the next run starts clean, with `ENVIRONMENT_ID` set from `.pool.pool_id`:

```bash
curl -fsS -X DELETE -H @- \
  -H "anthropic-beta: ccr-byoc-2025-07-29" -H "anthropic-version: 2023-06-01" \
  "https://api.anthropic.com/v1/code/runners/self-hosted/pools/$ENVIRONMENT_ID" \
  <<<"Authorization: Bearer $ADMIN_TOKEN"
```